A student in a criminal defense clinic knows his client by name, but he sees no file with that name among last semester's transfer notes. He needs to work out which file belongs to his matter.

The legal-clinic plugin (Claude for Law School Clinics), from Anthropic's claude-for-legal GitHub repository, names each case handoff memo with the case's case_id, the identifier for that case. The case_id is taken from `deadlines.yaml` or from the intake record. The memo appears in the semester's folder under `handoffs/` as:

```
[case-id].md
```

Using the case_id keeps the name consistent with the other files for the case. The communications log at `client-comms/[case-id]/log.md`, for example, uses the same identifier. He looks up the case_id in `deadlines.yaml` or the intake record and opens the memo with that name.